**Plain text `document` blocks in Create Session (Claude Managed Agents on Amazon Bedrock, beta)**

A `document` content block with a `source` of type `text` passes plain text to the model. It belongs in the `content` array of a `user.message` event in `initial_events`, the events sent with `POST /anthropic/v1/sessions`. The text goes in `data`, which must not be empty, and `media_type` must be "text/plain". Two optional fields sit on the block itself: `title` names the document, and `context` gives the model additional context about it.

```json
{
  "type": "document",
  "source": {
    "type": "text",
    "media_type": "text/plain",
    "data": "Release checklist: run tests, tag the build, publish notes."
  },
  "title": "Release checklist",
  "context": "The team follows these steps for every release."
}
```